**Go SDK for Claude: does `AppendMessages` let me cancel a tool call?**

No. Some Claude SDKs let you take over from the tool runner (the beta helper that calls the API, executes your tools and sends results back) by supplying the assistant message and a `tool_result` for every call yourself. The Go runner has no such mechanism. `AppendMessages` doesn't take over the loop, and the tool's function still executes.

If you stay on the runner, make the approval decision in the tool's handler: ask first, and return a "user declined" result in place of doing the work when approval is withheld. The alternative is a manual agentic loop, which is the recommended approach for human-in-the-loop approval.